`accepted` is the status a Claude Enterprise invite takes once its recipient accepts, and accepting is what turns that person into a member. Before then, an invite created through the Admin API reads as `pending`, its invitation email having been sent at creation. The other way out of `pending` is `expired`, reached when the time in `expires_at` passes. The server assigns that time.